When a tool sent to the Claude API is explained in one short line, Claude has many unanswered questions about its behavior and usage. Take a `get_stock_price` tool described only as "Gets the stock price for a ticker.", whose `ticker` parameter is a bare string with no explanation. A stronger version states that the tool returns the latest trade price in USD, that it fits questions about a specific stock's current price, and that `ticker` is a symbol such as AAPL for Apple Inc. Purpose, timing, returned data and parameter meaning are what a good tool `description` spells out.